# On-call runbook: a fallback model in trouble

**Scope:** server-side fallback, a beta (`server-side-fallback-2026-07-01`) on the Claude API and on Claude Models on Google Cloud (Anthropic managed). When a request sets `fallbacks` and the requested model refuses, the API can retry it on another model. This runbook assumes that `claude-fable-5` is requested and `claude-opus-4-8` is the first fallback.

**Step 1. Look at what the caller received.** Trouble on the fallback model surfaces in one of two ways.

| Condition on `claude-opus-4-8` | Caller receives |
| --- | --- |
| Rate limited or overloaded | The refusal from `claude-fable-5` |
| Server error after its attempt started | That error, as on a direct request |

**Step 2. Don't search for 429 or 529.** Those errors from the fallback model are never passed along. Entries listed after it in `fallbacks` stay unused too, so a longer list doesn't rescue the request.

**Step 3. Read `stop_details.recommended_model` on the refusal.** A value of `claude-opus-4-8` points to rate limiting or overload on that model. A `null` points elsewhere: a workspace rate limit of 0, an excluded refusal category, a category for which default routing has no model, a tool-use block left open in a stream, or a declined compaction summary. Requests with structured outputs or strict tool use have further cases of their own.

**Step 4. Account for the load.** The declined `claude-fable-5` attempt ran, so it counts against the `claude-fable-5` limits. Every attempt that runs is charged to the limits of the model that ran it. An attempt that a rate limit blocked counts as one request and consumes no tokens.